**Q: To add step-by-step reasoning to the Claude Cookbook's RAG classifier, do I have to rewrite the prompt and drop the stop sequence?**

Neither is needed. The Python function `rag_chain_of_thought_classify` in "Classification with Claude" keeps the retrieval-augmented (RAG) prompt's `<categories>`, `<ticket>` and `<examples>` sections and swaps the closing instruction for this:

```
First you will think step-by-step about the problem in scratchpad tags.
You should consider all the information provided and create a concrete argument for your classification.
Respond using this format:
<response>
<scratchpad>Your thoughts and analysis go here</scratchpad>
<category>The category label you chose goes here</category>
</response>
```

The scratchpad is where Claude Haiku 5.5 writes its reasoning before the final label. The `client.messages.create` call still passes `stop_sequences=["</category>"]`, and the label is still whatever follows `<category>` in the text blocks.